**Claude Code v2.1.285 and the missing `./` message**

Version 2.1.285 of Claude Code is the dividing line for how `claude plugin validate` describes one mistake in `marketplace.json`: a relative-path plugin `source` that lacks its leading `./`. Before that version, the command printed the generic `Invalid input`, the same text used for unknown source types and missing required fields. From v2.1.285, it prints `Invalid string: must start with "./"`. The value `"."` and bare names under `metadata.pluginRoot` don't need the prefix.